**Added the Opus checkpoint, overall score didn't move**

*Some tasks improved, the aggregate is unchanged, and Opus now consults before simple first steps. Did I install it wrong?*

Your result resembles Anthropic's own testing of the checkpoint system prompt block for Opus executors using the advisor tool (beta, Claude API), which lets the executor consult a stronger model. A close variant of the block raised pass rates by roughly 7 to 10 percentage points on tasks where Opus had been under-calling. It also made Opus over-call on tasks whose first action needs no planning, and the net effect on a mixed workload was roughly flat. The tested variant predated the Hard rule's carve-out for read-only commands like `ls` and `find`. Keep the block only where you've observed Opus skipping consults that would have helped.